**Q: How are permissions handled when Claude calls the Nimbus Land plugin? I'd rather it not modify our apps unprompted.**

Nimbus Land's listing in the Claude marketplace describes two checks on every call. Each one is checked against the access you approved and against your role in your organization. The listing also separates tools by what they do: read-only tools are marked as read-only, and tools that change things ask first. These are claims from the Nimbus Land listing. The same page carries a warning that Anthropic does not control which tools developers make available and cannot verify that they will work as intended or that they won't change.